**`client.beta.organization.plugins`**

`client.beta.organization.plugins` manages an organization's plugins in the Anthropic Python SDK, in beta. `create(**params)` sends POST and `list(**params)` sends GET to /v1/organizations/plugins. On /v1/organizations/plugins/{plugin_id}, `retrieve(plugin_id, **params)` sends GET, `update(plugin_id, **params)` sends POST and `delete(plugin_id)` sends DELETE. `create`, `retrieve` and `update` return `BetaPlugin`, `list` returns `SyncPageCursor[BetaPlugin]`, and `delete` returns `BetaDeletedPlugin`.

```python
# client is an SDK client; the dicts hold request parameters
plugins = client.beta.organization.plugins
plugins.create(**create_params)
plugins.list(**list_params)
plugins.retrieve(plugin_id, **retrieve_params)
plugins.update(plugin_id, **update_params)
plugins.delete(plugin_id)
```